An IT services owner is ready to approve emails to twelve businesses. He doesn't realize that three of the addresses were guessed from a pattern and never confirmed.

Anthropic's outreach-composer skill, one of the skills in the Small Business plugin, tells Claude to raise this before anything goes out. Claude flags how many addresses are inferred, recommends confirming them first, explains the risk to the sending domain, and offers a choice. The skill's example:

```
⚠ 3 of 12 contacts are inferred, not verified. Recommend confirming those
first — bounces at volume hurt your sending domain for months, including your
customer mail.

Approve all 12, or just the 9 verified?
```

The decision stays with the owner, who can approve everyone or only the verified contacts. The skill's reasoning is that owners cannot be expected to know this risk, so Claude must give them the real choice.